**Q: Good news, a working group just agreed to sponsor my MCP proposal! What changes on the pull request now, and do I update the status myself?**

Setting the status is the sponsor's job. Once a group agrees to sponsor a Model Context Protocol (MCP) Specification Enhancement Proposal (SEP), the pull request is marked ready for review. The SEP's `Sponsor` header names the person who acts on the sponsoring group's behalf, in a form such as:

```
Name (@handle), on behalf of the Transports Working Group
```

That named person sets the status to `draft`. At this stage review is informal and takes place in the comments on the pull request.